`OpenTelemetryContentModeContent` belongs to the `option` package of the Anthropic Go SDK and names a content mode for OpenTelemetry traces. It is a value, so it does not go into the client constructor on its own. It is wrapped in the client option `option.WithOpenTelemetryTracesContentMode`, and that option is what `anthropic.NewClient` receives:

```go
client := anthropic.NewClient(
    option.WithOpenTelemetryTracesContentMode(option.OpenTelemetryContentModeContent),
)
```